"They're unbilled, so dropping them is free," reasons the developer of a music-arranging assistant whose users keep revising the melody from their first message. To stop rejections, the app opted into having the Claude API drop thinking blocks that fail the preserved-thinking check, a beta option on models where reasoning is tied to the conversation that produced it.

The dropped blocks are indeed not billed, yet the session can still cost more for two reasons. First, a dropped thinking block is a prompt-cache breaker: the messages cache changes from that block onward, so later content no longer matches what was cached. Second, the model may think again to rebuild the reasoning that was removed.

Appending the revised melody as a new message, with `system`, `tools` and earlier messages untouched, keeps both the cached prefix and the earlier reasoning valid.